**`asyncio.to_thread` inside `approve()`**

`asyncio.to_thread` runs blocking work from async Python code, and it is the tool to use in an app that pairs the Claude Managed Agents session tool runner (`client.beta.sessions.events.tool_runner`) with an async event loop. Two places in such an app must not block: `approve()`, the developer's function that decides on paused tool calls, and the async tools themselves. Below, `check_rule` stands for your own blocking function.

```python
import asyncio

async def approve(event) -> bool:
    return await asyncio.to_thread(check_rule, event)
```